An `exclude_tools` entry is a tool's name, and it tells `clear_tool_uses_20250919` never to clear that tool's uses or results. The strategy is the tool result clearing part of context editing on the Claude API, available in beta with `context-management-2025-06-27`. The option defaults to none, and its purpose is preserving important context. Protected results continue to take up room in the context. This Python edit protects web search:

```python
{
    "type": "clear_tool_uses_20250919",
    "exclude_tools": ["web_search"],
}
```